**What an offering's classification controls**

An offering's classification on Claude Platform is either promptable, meaning that your own customers (end customers) give Claude open-ended instructions and get open-ended output, or non-promptable, meaning that one or both are reliably limited. The classification, which matters when you offer Enterprise Frontier Safeguards (EFS) or, on certain models, zero data retention (ZDR), sets two things: which end customers you can serve and how many user profiles you need.